**A shell tool that keeps its own name**

Priya maintains a deployment assistant, and her home-made shell wrapper has always been called `run_shell`. She is replacing it with a predefined tool and wonders whether her dispatcher can keep matching the old label.

The beta Claude Messages API (`POST /v1/messages`) defines a bash tool in two versions, selected through `type`: `bash_20241022` and `bash_20250124`. Neither lets her pick the name. Both fix `name` to `"bash"`, the string the model uses to call the tool and the one that shows up in `tool_use` blocks. Her JSON `tools` entry for the later version is:

```json
{"type": "bash_20250124", "name": "bash"}
```

The earlier version differs in its `type`:

```json
{"type": "bash_20241022", "name": "bash"}
```

Priya changes her dispatcher to match `bash`, and that check holds for whichever of the two versions she declares.